`F<n>.md` is the note that the Claude Security plugin for Claude Code writes beside each `F<n>.patch` file. Read it before applying the patch, because it has the exact command to run, such as:

```bash
git -C "$(git rev-parse --show-toplevel)" apply CLAUDE-SECURITY-<timestamp>/patches/F1.patch
```

Put each patch in a pull request of its own so that it can be reviewed and tested separately. Should `git apply` refuse a patch, go back to that patch's note.